A marketing coordinator at a vocational college sees that last month's campaign shows few enrolments. Prospective students often take time to decide, so she asks whether the campaign did poorly or whether its results are still arriving.

Her question is about conversion lag, the delay before a conversion happens, and cohort maturity, how far a group's results have come in. The Claude marketplace plugin Attribution PPC & Organic - Automations.app includes the `attribution-conversion-lag` skill, which is for use when conversion lag and cohort maturity is the primary task.

The skill chooses a consistent date basis, either acquisition date or conversion date. It also estimates maturation, with a limit: it does so only from available comparable historical cohorts. For the coordinator, any estimate would have to rest on earlier groups that are comparable to last month's. The skill is read-only, as are all 16 in the plugin.